**How payroll-prep handles anomalies**

The payroll-prep skill in Anthropic's small-business plugin flags every anomaly it finds in timesheet data. Its description names missed punches, overtime spikes, rate changes, mid-period hires and terminations, and hours off the schedule. The stated rule is: "Anomalies are always raised, never quietly corrected." After the owner runs the payroll, the journal either posts to the ledger or goes to the bookkeeper.